The Claude Agent SDK served as Agemo's starting point for CodeWords, its AI workflow automation platform, according to co-founder Osman Ramadan in Anthropic's case study. Ramadan also said that Agemo was in active discussions with Anthropic's API team about how the company could contribute its work back to benefit the broader developer community.